The backend lead at a pet-sitting marketplace registered the iPhone app in the Claude Console yesterday. Today the mobile developer asks in chat which value she should put in the Swift code, given that the app is supposed to carry no API key.

With App Attest, the keyless way for iOS and macOS apps to call the Claude API, the value is the client ID of the app integration, which is the registration that the lead created. It has the form `clid_...` and is copied from the integration's **Overview** tab in the Claude Console.

In the app, she passes that client ID to `.appAttest(clientID:)`. The app uses App Attest through the Claude for Foundation Models Swift package, which is in beta, requires the OS 27 betas, and might change its APIs during the beta.